**`blockedPath`, `decisionReason` and `agentID` (TypeScript Agent SDK)**

`blockedPath`, `decisionReason` and `agentID` are optional strings in the `options` argument of the TypeScript Agent SDK's `canUseTool` permission callback. `blockedPath` is the file path that triggered the permission request, if applicable. `decisionReason` explains why the request was triggered. `agentID` is the sub-agent's ID when the call runs within a sub-agent.

```typescript
blockedPath?: string;
decisionReason?: string;
agentID?: string;
```